An engineer drops Claude's effort setting to save money, runs the eval once, opens the three hardest cases and sees that all three still pass. That observation cannot justify the change. At reduced effort the failures move between runs, so those cases might fail next time while others recover. What justifies the change is repeating the eval several times and showing that the combined quality is no worse than before. In an eval-driven cost-reduction search for a Claude app, this requirement is called aggregate non-inferiority over multiple runs.